A monitoring tool that only needs to see a Claude Enterprise organization's IP allowlist has no use for the ability to overwrite it. Its Enterprise Admin API key can hold `read:ip_allowlist` alone. Once a tool has to swap in a new list, the scope to select is `write:ip_allowlist`, which grants replacement and reading together. Note that the Admin API's IP allowlist endpoints are a beta feature.